A browser extension for annotating sheet music stores each user's model choice, and support tickets show that some stored choices date back years. The developer wants one fallback rule for retired Claude models.

The family name is enough, since each family has a single suggested successor. In Python:

```python
SUCCESSOR = {
    "opus 4": "claude-opus-5-6", "opus 4.1": "claude-opus-5-6",
    "sonnet 3.5": "claude-sonnet-5-6", "sonnet 3.7": "claude-sonnet-5-6",
    "sonnet 4": "claude-sonnet-5-6",
    "haiku 3": "claude-haiku-5-5", "haiku 3.5": "claude-haiku-5-5",
}
```

Retired Opus choices go to Claude Opus 5.6, retired Sonnet choices to Claude Sonnet 5.6, and retired Haiku choices to Claude Haiku 5.5. The retired status applies to the Claude API, Claude Platform on AWS, Claude Models on Google Cloud (Anthropic managed) and Microsoft Foundry. Amazon Bedrock and Claude Models on Google Cloud (Google managed) keep separate retirement schedules.